A file armed with the ask button in Claude Code's changes pane stays armed through a task's notice, a scheduled prompt or a peer's message. When the person's own prompt is submitted, the file is rechecked, its hunks (the blocks of changed lines) join the context, and the arming is cleared. Separately, once a main-loop turn finishes with the pane seen, the following poll requests a fresh `revision` from a version control system other than git. The diff mod behind `/diff` does the first in `prompt.submit` and the second in `turn.complete`.